An employee whose agency has set up the desktop app does not have to create a Claude account before using it. Their existing work account is the credential, and the setup is the agency's job rather than the employee's. This is how access works in Claude Desktop when the app is connected to Claude for Government: the agency prepares the app, and the user signs in with their work account.